Step 4 of the prospect-intake skill, in Anthropic's Claude for Financial Advisors plugin, is the compliance step. It runs /compliance on two of the skill's three outputs: the Prospect Summary (A) and the What-to-Expect Memo (C). The skill's stated reason is that both documents are prospect-facing and fall under the same marketing/antifraud rules as client communications. The third output, the Analyst Handoff (B), is written for the firm's analyst team, stays internal, and does not go through /compliance.